**Safety Case and Transcript storage** is one of two ways your team can read the request and response copies kept after an organization gets Enterprise Frontier Safeguards (in beta) on Claude Models on Google Cloud (Anthropic managed). The other is Anthropic flagging a copy for your review. Workspaces configured to retain data, in Anthropic-managed storage or your own bucket, may keep these copies of API traffic. Reconfiguring workspace or organization settings later doesn't remove copies already kept.